# Prompt review: the technical article generator

**Change under review:** an application on the Claude API generates technical articles with a single prompt. The author wants to lengthen the prompt again because drafts keep breaking the style rules.

**Reviewer:** The prompt already says four things plainly: no mention of being written by an AI, no emojis, no clichéd or overly casual language, and a professional, technical tone. Clarity isn't the gap. With many constraints in a long prompt, Claude might still violate some of them, so emojis, AI mentions or an unprofessional voice can slip through.

**Author:** What would you do instead of adding more text?

**Reviewer:** Chain two requests, so that the second works on the result of the first. Keep the current prompt as request one and treat its output as a draft that may have flaws. Request two supplies that draft and gives targeted instructions for fixing the issues. For example:

```
Revise the article provided below. Follow these steps to rewrite the article: 1. Identify any location where the text identifies the author as an AI and remove them 2. Find and remove all emojis 3. Locate any cringey writing and replace it with text that would be written by a technical writer
```

The article has to be included in that request, since the instructions refer to "the article provided below."

**Author:** That is a second request to build and maintain.

**Reviewer:** It looks like more work, yes. Chaining often gives better results than cramming everything into one prompt, and repeated rule violations suggest that this task is complex enough to split.

**Outcome:** changes requested. Add the revision step.